**Automating responses to Claude Code events**

Validating an operation, enforcing a policy, supplying extra context or connecting an external tool to a workflow all call for something that runs when a particular event occurs in Claude Code. The mechanism for this is the hook, an automation script driven by events. This description comes from the hook-development skill, part of the plugin-dev toolkit in anthropics/claude-plugins-official.